Attaching a Claude Tag Bundle is handled by a dedicated resource in Anthropic's Terraform provider, separate from the Slack channel's own resource. That separation matters when a channel leaves Terraform's management: if the attaching resource is destroyed, the Bundle is detached. To keep an attachment, write a `removed` block with `destroy = false` in place of that resource's block, one for each `anthropic_beta_claude_tag_bundle_target` that the channel has. The Claude Tag API is in beta and serves Claude Enterprise organizations only.